**Lecture notes: two tools for shaping Claude's output, and how firm each one is**

Claude 4.5 and earlier models let a developer steer the start of a reply with a prefill, meaning an `assistant` message placed last in `messages`. All other models, Claude Opus 5.6 among them, answer a prefill with a 400 error. A request without one ends on a `user` message and gets its shape from one of two places.

**Tool one: structured outputs.** Set through `output_config.format`, this feature makes the response follow a JSON schema. It's the choice whenever the goal is schema-following JSON. It replaces a prefill and can't be added to one: on Claude 4.5 and earlier models, a request carrying both returns a 400 error.

A schema can also narrow a single value. Suppose a weather app needs one of `sunny`, `cloudy`, or `rainy`. Listing them in an `enum` limits the value to those options. One exception applies, which is capitalization on Claude 5.5 and earlier models.

**Tool two: the system prompt.** This is the `system` field of the Messages API request, and it serves two goals:

- For a format other than schema-following JSON, such as a numbered list, describe the format there.
- For a reply with no preamble, ask there for a direct answer.

**How firm is each?** Structured outputs make the JSON follow the schema, apart from the capitalization exception for `enum` values. A system prompt instruction is weaker than the prefill it replaces, because it doesn't guarantee how the response starts. An app that asks for a numbered list this way should check the response's text in code before using it.